"Always allow" in Code sessions over SSH changed in Claude Desktop v20.10192.0, released 2026-12-29, for third-party (3P) deployments. For tools of the organization's `managedMcpServers`, the choice could from then on last for later sessions on the same SSH host. Administrators prevented this by setting `mcpPersistentAlwaysAllowEnabled` to `false`.